**Memory versions (`memver_…`)**

A memory version is the immutable record that Claude Managed Agents creates on every write to a memory store, its collection of text documents kept across sessions. Versions carry IDs prefixed `memver_…` and can be listed, retrieved or redacted. They are retained for 30 days, and recent versions are always kept. No restore endpoint exists; to go back to an earlier state, the developer writes the old `content` again. Optimistic concurrency is supported through a `content_sha256` precondition.